Claude 3 Haiku and Claude 3.5 Sonnet were two model upgrades for the education company StudyFetch. Anthropic's case study reports that the team saw a significant increase in user satisfaction ratings after moving to Claude 3 Haiku, followed by even more dramatic improvements with Claude 3.5 Sonnet. CEO Esan Durrani recalled, "When we tested Claude 3.5 Sonnet, it was immediately clear—this was the most accurate model we'd ever seen."